Priya is building an internal dashboard that charts how many tokens her company consumes each day, and she wants to define her response types before she writes the fetch code. Her organization is on a Claude Enterprise plan and already calls the legacy Get Token Usage Over Time endpoint, `GET /v1/organizations/analytics/usage_report`, with an API key that has the `read:analytics` scope.

The response has five top-level fields: `data` (the time buckets), `data_refreshed_at`, `has_more`, `next_page` and `organization_id`, which is the ID of the Organization. The `anthropic-version` header is optional on this endpoint.

```bash
curl -G https://api.anthropic.com/v1/organizations/analytics/usage_report \
    -H 'anthropic-version: 2026-10-21' \
    -H "Authorization: Bearer $ANTHROPIC_API_KEY" \
    -d 'starting_at=2026-09-01T00:00:00Z'
```

For a new integration, she should use `GET /v1/organizations/analytics/usage` in the Usage and Cost Analytics API instead.